**Google Cloud has two Claude offerings, and so does AWS. On which of them do I pay Anthropic's 1.1x for US-only inference?**

One offering on each cloud. For Claude 4.6 and later models, the 1.1x multiplier for US-only inference applies on Claude Platform on AWS and on Claude Models on Google Cloud (Anthropic managed), just as it does on the first-party Claude API.

Amazon Bedrock and Claude Models on Google Cloud (Google managed) are different. They are partner-operated platforms where the cloud provider invoices you, and they have independent regional pricing, so check Amazon's or Google's price list for those. On Claude in Microsoft Foundry, the multiplier applies to deployments that use the US Data Zone Standard deployment type.